**How does Claude Platform know whether a given request is under EFS?**

It goes by workspace, and the workspace comes from the Developer API key or workspace ID that you send with the request. Enterprise Frontier Safeguards (EFS), in beta, is Zero Data Retention for eligible organizations that use Claude's most capable models. It takes effect per workspace and then covers requests to all models there.

Suppose your organization has one workspace where EFS is in effect and another where it isn't. A Messages API request carrying the first workspace's Developer API key or ID is handled under EFS. The same request carrying the second workspace's key or ID is not. When you check which services are on EFS, look at the key or workspace ID that each service sends.